Lucia edited her plugin's options halfway through a working session and wants to know when the new values apply. According to the plugin-settings skill in the plugin-dev plugin, changes to a settings file such as `.claude/my-plugin.local.md` require restarting Claude Code, and hooks cannot be hot-swapped within a session. She therefore saves, exits, and starts again with `claude` or `cc`, at which point the new settings load. Plugin authors are told to spell this out in their README, and the skill supplies the wording:

```markdown
## Changing Settings

After editing `.claude/my-plugin.local.md`:
1. Save the file
2. Exit Claude Code
3. Restart: `claude` or `cc`
4. New settings will be loaded
```